**Freeing slots held by inactive sessions**

By default a Claude Code self-hosted runner has no idle release, because the setting's default of `0` turns it off. The runner, which executes cloud sessions on your hosts (public beta, Team and Enterprise plans), can give up a slot after a set number of inactive minutes, counted once a turn ends or the session awaits the user. A background task that has finished holds the session busy no longer than `SELF_HOSTED_RUNNER_BG_RESULT_GRACE_MS`, and `--hold-idle-file` postpones release. The control is `--release-idle-session-min <n>`, or `SELF_HOSTED_RUNNER_SESSION_IDLE_MS` in milliseconds. Add `--kill-session-after-min` too, since certain sessions aren't counted as idle.